**Custom role with no group or no assigned custom roles (Claude Enterprise)**

The Custom role on a Claude Enterprise plan carries no default capabilities or permissions; access comes entirely from the custom roles assigned to the member's groups. A member set to Custom therefore has no permissions in two cases: when they aren't in any group, and when their groups have no custom roles assigned. Such a member can't access any products and lands on their settings page when they sign in.